**Q: So strange: I log in successfully in the browser, and then the MCP Inspector still prints `auth_required`. Did the login not go through?**

The login worked. When the MCP Inspector prints `auth_required` after a successful login, your Model Context Protocol (MCP) server refused the new token. The message doesn't reveal why, because the Inspector prints the same text for a `401` and for a `403`.

To see which status it is, send the token yourself:

```bash
curl -i -X POST http://localhost:3000/mcp -H "Content-Type: application/json" -H "Authorization: Bearer <token>"
```

Replace `<token>` with the access token. For a `401`, start with the token's `iss` and `aud` claims. For a `403`, look for an `insufficient_scope` error in the response.